The **Name** of a Claude Tag bundle, a set of access Claude takes on in Slack, is what an admin reads when deciding which bundles to add to a channel, so it works best when it says what the bundle grants. Examples are `data-readonly`, `github-write`, `monitoring`, and `gtm-tools`. A capability name stays meaningful when the same bundle serves several teams. A team name such as `devprod-team` works when one team's full access is the unit being reused.